**Keeping untrusted invoices and vendor statements in one tier**

Supporting invoices and vendor statements are treated as untrusted input by the month-end close agent in Anthropic's anthropics/financial-services repository. Of its three tiers, only one comes into contact with them, namely `ledger-reader`. The other two, `rollforward` / Orchestrator and `poster`, do not touch those documents. This arrangement is called three-tier isolation, and it is the security model of the Month-End Closer managed-agent template in `managed-agent-cookbooks/month-end-closer`.